**A retry loop for cut-off code**

For a 3D-printing slicer project, a developer wrote a loop that spots unfinished output from a Claude Sonnet 5.5 coding agent and asks again. The output limit in those requests was copied from an earlier integration that ran without thinking.

That inherited limit is the likely cause. On Claude Sonnet 5.5, thinking counts toward `max_tokens` even when the thinking content isn't returned, so a value sized for a request without thinking can cut the reply off. The limit needs room for both the thinking and the expected reply.

Agentic coding has a specific recommendation: set `max_tokens` to 128,000, which is the maximum for Claude Sonnet 5.5, and stream the response. Other features in the project, such as a short help chat, still need a limit that covers thinking as well as visible text.